A `tool_use` block appears in a Claude API response when Claude calls a user-defined tool, which is a tool whose schema and code come from the developer. The block carries the tool name and a JSON object of arguments. The application extracts those arguments, runs the operation, and returns the output in a `tool_result` block on the next request.